**Q: I changed our tier's default model and people started telling me Claude Desktop asked them to restart. Is that normal? Some still see the old default.**

Both are expected. In Claude for government, setting or changing a seat tier's **Default model** makes Claude Desktop prompt users on that tier who have the app open to restart.

The change also isn't instant. Edits to **Default model** and **Always start with the default model** reach users when Claude Desktop next refreshes its configuration, and the new default appears the next time they start the app. Someone who hasn't started Claude Desktop again will not see it yet.

To avoid the restart prompt, set a tier's **Default model** before its users first open Claude Desktop.